The supported model list for multiagent orchestration in Claude Managed Agents (beta), the feature where one agent coordinates others in a session, has 20 entries. Grouped by family, they are:

- Fable: `claude-fable-5-2`, `claude-fable-5-1`, `claude-fable-5`
- Mythos: `claude-mythos-5-2`, `claude-mythos-5-1`, `claude-mythos-5`, `claude-mythos-preview`
- Opus: `claude-opus-5-6`, `claude-opus-5-5`, `claude-opus-5`, `claude-opus-4-8`, `claude-opus-4-7`, `claude-opus-4-6`, `claude-opus-4-5-20251101`
- Sonnet: `claude-sonnet-5-6`, `claude-sonnet-5-5`, `claude-sonnet-5`, `claude-sonnet-4-6`
- Haiku: `claude-haiku-5-5`, `claude-haiku-4-5-20251001`